**Q: We embed Zoom meetings in a browser app, and I can't find any AI Companion object to call. How is AI Companion governed on the web, and can I see anything about it?**

The Zoom Web SDK doesn't expose direct AI Companion controls, says the AI Companion reference in the partner-built Zoom plugin for Claude, in Anthropic's knowledge-work-plugins repository. Account settings, meeting settings and host controls determine how AI Companion behaves, and the Web SDK respects those settings automatically. Your web app can check the meeting info for AI-related settings by calling `ZoomMtg.getCurrentMeetingInfo` with a callback:

```javascript
ZoomMtg.getCurrentMeetingInfo(function(result) {
  console.log('Meeting info:', result);
});
```